Design-quality cues are phrases in a prompt, such as "top-tier design" or "industry-leading aesthetic," that set the bar for an artifact Claude creates. These markers push Claude toward stronger execution than its default output. A sales prep request might end this way: "This artifact should follow top-tier design standards. Create an industry-leading MedTech company meets top creative agency aesthetic."